**Is "Execute Tool" the same thing as "Run Tool"?**

Newbie here! I'm testing my Python MCP server in the browser inspector. My tutorial keeps saying to click "Run Tool", but all I see is "Execute Tool", and I'm nervous about clicking the wrong thing.

**Answer:** Go ahead and click it, because it is the same button under a new name. Version 1 of the MCP Inspector labelled it "Run Tool", and version 2 calls it "Execute Tool". Since `mcp dev` in the Python MCP SDK now starts version 2, "Execute Tool" is the label to expect. Select your tool, fill in its required parameters, press "Execute Tool", and the inspector runs the tool and shows the results.